**Where Claude Code's `/sandbox` saves changes, and the error when it can't**

Changes made in Claude Code's `/sandbox` command are written to `.claude/settings.local.json`. That save can fail, for example when the file contains invalid JSON. After a failed save, the adjustment you made to Bash sandboxing, the feature that confines where Claude's shell commands write and which hosts they reach, has not been recorded in the file. Claude Code reports this outcome with the error `Sandbox settings not changed`, along with a reason to read before choosing a fix.